To save time, a team lead at a car-rental company plans to paste one admin key into a shared vault so that a dozen developers can adjust which services Claude reaches from Slack.

That key is more powerful than the plan assumes. In the Claude Tag API (beta, Claude Enterprise organizations only, beta header `experimental-claude-tag-2026-10-21`), domain entries in a Claude Tag Bundle allow or block Claude's requests to hosts. An Enterprise Admin API key with the `write:claude_tag` scope can add entries that allow hosts. It can also delete block entries, no matter who added them, unless they are read-only. Anyone holding the key can therefore widen Claude's network access.

Limit who holds such a key. Developers who only need to see which hosts a Bundle allows or blocks can work with a key that has the `read:claude_tag` scope.